An agent that only posts replies in Slack can be given the ability to take actions, with Slack or GitHub MCP as examples. In the Slack × Claude Managed Agents quickstart of anthropics/claude-quickstarts, the credential is handled by a vault file, `vaults/<name>.yaml`, which the `ant` CLI's `ant apply` manages starting with ant 1.34. The session then receives `vault_ids`, while `agents/slack-assistant.md` gains `mcp_servers` and `mcp_toolset`. Together these steps make up the MCP tools extension.